**Spend cap reset time in Linked billing**

A reached spend cap blocks the requests that an app bills to a customer through Linked billing, the Claude Platform beta. The block ends at 00:00 UTC on the first day of the next month, or earlier if the customer raises or removes the cap. Edits aren't instant: a changed cap needs about a minute to apply. For example, an app that hits its cap on March 20 stays refused until April 1 at 00:00 UTC unless the customer acts first.